`shared_line_member` is the resource in the Zoom Phone OAuth scopes for shared line group membership. According to the Zoom plugin's granular scopes reference in anthropics/knowledge-work-plugins, the write form serves "Add members to a shared line group". The delete form serves two endpoints, "Unassign a member from a shared line group" and "Unassign members from a shared line group".

```
phone:write:shared_line_member:admin
phone:write:shared_line_member:master
phone:delete:shared_line_member:admin
phone:delete:shared_line_member:master
```